**A newly allowlisted domain has no effect in a running Cowork session**

A domain added to the allowlist in the middle of a Claude Cowork conversation stays ineffective for that conversation, and so does a switch of the network access mode. The fix is to begin a fresh conversation. This happens because Cowork applies an organization's network settings, found under **Code execution** in **Organization settings > Capabilities**, at session creation.